# Decision guide: choosing how Claude Code handles a message you send (TypeScript Agent SDK)

Three optional fields on `SDKUserMessage`, the user input type in the TypeScript Agent SDK, change how Claude Code treats a message: `shouldQuery`, `client_composed` and `priority`.

**You want to add context and get no reply yet.** Set `shouldQuery: false`. The message joins the transcript without starting an assistant turn and is merged into the next user message that starts one. No model call is spent on it.

**The text must arrive literally.** Set `client_composed: true`. Claude Code then leaves `@path` mentions unexpanded and doesn't run text beginning with `/` as a command. If the `verbatimPrompts` option is on, the SDK already sets the field on every message. This needs TypeScript Agent SDK v0.3.280 or later and Claude Code v2.1.248 or later.

**A turn is running, and timing matters.** Pick a `priority`:

- `'next'`, which is also the behavior when the field is missing: Claude reads the message within the same turn once its running tool calls finish. Should the turn end first, the message starts the next turn.
- `'later'`: Claude Code holds the message until the turn is over, then sends it as a new turn.
- `'now'` together with a `uuid` and `origin: { kind: "human" }`: on Claude Code v2.1.286 or later, work that can continue moves to the background and Claude reads the message in the same turn. Shell commands, subagents and MCP tool calls qualify, and WebFetch and WebSearch calls do from v2.1.287. Otherwise the turn is interrupted and Claude reads the message next.
- `'now'` without that origin: Claude Code interrupts the turn, and the message is what Claude reads next.